# Decision guide: will this edit replace my Bundle Target?

The `anthropic_beta_claude_tag_bundle_target` resource of the Anthropic Terraform provider attaches a Bundle to a Slack target. Before editing one, check which argument is changing, because Terraform handles an edit in one of two ways. An in-place update keeps the resource, while a replacement destroys it and creates it again.

**Are you naming a different Bundle?** The required `bundle_id` string, which starts with `capp_`, cannot be updated in place. Expect a replacement.

**Are you switching the kind of target?** The required `type` string takes "slack_channel" or "slack_workspace". Moving from one to the other also destroys and re-creates the resource.

**Are you pointing at another workspace?** The optional `slack_workspace_id` string, which starts with `slws_` and identifies the Slack workspace to attach the Bundle to, forces a replacement when it changes. The same applies to `slack_channel_id`.

**Are you editing `betas` and nothing else?** This is the case that updates in place. The optional `betas` argument is a list of strings sent in the `anthropic-beta` header. Its values are additions: the resource always sends `experimental-claude-tag-2026-10-21`, and the provider's own `betas` are sent too. The in-place behavior is conditional on this list being the only thing that changes.

**Has the API stopped accepting one of your `betas` values?** Fix the list first, then apply without a refresh:

```shell
terraform apply -refresh=false
```